**We run several self-hosted Claude Managed Agents servers on one Postgres database. If my client streams a session from server A and server B records an event, how long until the client sees it?**

At default settings, the wait is at most about 25 milliseconds. Each server regularly asks the database for the newest events in the sessions its clients are streaming, and `store.event_poll_interval` sets how often. An event recorded by a different server waits no longer than roughly one interval before reaching the stream.

The default is `25ms`, the environment variable is `CMA_STORE__EVENT_POLL_INTERVAL`, and the setting applies only with `store.backend: postgres`. Raising it means less frequent polling and a longer possible wait for events from other servers.